**Confirming an Okta SSO/SCIM email mismatch for Claude**

Confirming an Okta SSO/SCIM email mismatch means comparing two settings in the Okta app for Claude (Enterprise plans and Console organizations with SCIM provisioning). For SCIM, open Applications → [Claude App] → Provisioning → To App → Attribute Mappings and read the Value column of the email (or `userName`) row. For SAML, open Sign On → SAML Settings → Edit → Attribute Statements and read the email attribute's Value. For OIDC, review the email entry in Claims under Sign On → OpenID Connect ID Token. Different Okta fields on the two sides confirm the mismatch.